New versions of a plugin listed in Anthropic's directory come from one place in the GitHub repository, called the tracked branch or tag. With nothing specified, that place is the default branch. A developer who picks a tag should expect it to remain on the same commit until they change the tag. The choice is entered in the developer portal's **Branch or tag (optional)** field.